It is late in the quarter, and an analyst on Daniel's team has run into her spending cap and asked for more. Daniel, the organization's administrator, already has the ID of her pending request and a terminal open, and he wants to grant $500 a month with one command.

The Claude API's Approve Spend Limit Increase Request endpoint (beta) does this. It writes a per-user spend limit for the requester and moves the request to `approved`:

```bash
curl https://api.anthropic.com/v1/organizations/spend_limit_increase_requests/$SPEND_LIMIT_INCREASE_REQUEST_ID/approve \
    -H 'Content-Type: application/json' \
    -H 'anthropic-version: 2026-10-21' \
    -H "Authorization: Bearer $ANTHROPIC_API_KEY" \
    -d '{
          "amount": "50000",
          "period": "monthly"
        }'
```

The `amount` is in minor units, so `"50000"` is $500.00 when the organization is billed in USD. Had Daniel omitted `period`, it would default to the period the analyst was blocked on. Anthropic emails her about the outcome unless `suppress_notification` is set.